"We already pay for Claude Models on Google Cloud, so please use that for the donor thank-you letters." A volunteer developer at an animal shelter reads this message from the board treasurer and is about to pick an SDK client.

The message does not yet say enough, because that name covers two separate offerings. Anthropic operates Claude Models on Google Cloud (Anthropic managed). Google operates Claude Models on Google Cloud (Google managed), which is Claude on Vertex AI and belongs to Google Cloud's Agent Platform. Plain "Google Cloud" is equally ambiguous.

Existing evidence may settle it: the SDK client name, the host in request URLs, or the IAM roles granted. A host of `claude.googleapis.com` means the Anthropic-managed offering, and a host containing `aiplatform` means Vertex AI. When none of these clues exists, the developer should ask the treasurer which of the two the shelter uses.